A grant writer asks Claude to draft a project proposal. The draft ends with a few questions about its assumptions, and she half expects one more sentence offering further help.

The discernment-nudge skill in Anthropic's anthropics/skills repository tells Claude to leave that sentence out. The skill's "nudge" is a block of two or three follow-up questions, introduced by "A few things worth a second look:" and placed at the end of a substantive answer. Nothing should come after it, and the skill names the kind of line to avoid: "let me know if you'd like me to dig into any of these." Its reason is simply that "The nudge is the closer." For the grant writer, the last bullet is the last line of the reply, and she can send any of the questions back as written.